The PKCE (Proof Key for Code Exchange) guide in the Zoom plugin of anthropics/knowledge-work-plugins traces what happens when an attacker intercepts the authorization code. The attacker tries to exchange the code for tokens, and the Zoom OAuth server refuses; the guide's flow marks this outcome "REJECTED: Missing verifier". The attacker does not have the `code_verifier`, the random secret the app generated, and cannot produce one that matches.